**Q: I have a default mode in my settings and sometimes pass a flag too. Which one wins when I start Claude Code?**

The flag does. For a new session in a terminal, Claude Code checks three sources in order and takes the permission mode from the first that applies:

1. The `--permission-mode` flag, or `--dangerously-skip-permissions`
2. `permissions.defaultMode` in a settings file
3. The built-in default

Suppose `~/.claude/settings.json` sets `permissions.defaultMode` to `"acceptEdits"` and you run this:

```bash
claude --permission-mode plan
```

That session starts in plan mode. Leave off the flag and it starts in `acceptEdits`. With neither a flag nor a setting, the built-in default decides. This order covers terminal sessions. Conversations that the VS Code extension starts follow the extension's own list instead.